An agency developer wants a code generator to edit her client's source and test folders while staying offline, leaving the environment file and secrets folder unchanged, and never reading her SSH keys. The README for Anthropic Sandbox Runtime (srt), a tool that enforces filesystem and network restrictions on processes, has a recipe for restricting a command to specific directories:

```json
{
  "network": {
    "allowedDomains": [],
    "deniedDomains": []
  },
  "filesystem": {
    "denyRead": ["~/.ssh"],
    "allowWrite": [".", "src/", "test/"],
    "denyWrite": [".env", "secrets/"]
  }
}
```

The `allowedDomains` list stays empty, so no host is on the allowlist. `denyRead` blocks reads of `~/.ssh`, `allowWrite` permits writes to the current directory, `src/` and `test/`, and `denyWrite` forbids writes to `.env` and `secrets/`. She saves the configuration in `~/.srt-settings.json` and prefixes the generator's command with `srt`.